**The catering worker that never picked up a job**

A catering company's menu-costing agent runs its tools on a machine in the company's own office. The developer gave that machine's identity the smallest role on offer, and now its first request for work comes back as HTTP 403.

On Claude Models on Google Cloud (Anthropic managed), this process is a self-hosted sandbox worker, and Google Cloud IAM checks each route it calls. The smallest predefined role, `roles/claude.viewer`, holds only `get` and `list` permissions on workspace resources. It therefore lacks `environments.processWork`, which polling for work requires, and `sessions.update`, which sending tool results requires.

The fix is to grant `roles/claude.user` on the Google Cloud project. That role includes every permission the worker needs. `roles/claude.admin` works as well, since it contains everything in the User role plus the permissions checked on the Anthropic organization.